Demos of AI holding meaningful conversations with data, together with emerging technologies like vector databases, convinced one founder that customer service could be transformed. That founder was Yasser Elsaid, and the company he went on to create is Chatbase. The origin story appears in Anthropic's case study on how the support platform uses Claude.